**Q: Best way to split documents for RAG with the Claude API? Fixed size?**

Fixed size is one option among many, and the best choice depends on your use case. In Retrieval Augmented Generation (RAG), chunking is the preprocessing step that breaks a document into smaller pieces so that only the relevant ones go into the prompt to Claude. Two example approaches are:

- **Equal-sized portions:** the text is divided into pieces of the same size.
- **Structure-based chunks:** the cuts follow the document's headers and sections, so a financial report could yield chunks like Risk Factors and Balance Sheet.

Each approach comes with trade-offs, which you need to evaluate for your specific application. Whichever you pick, the chunks included in a prompt might not carry all the context Claude needs.